Three outcomes are possible once Anthropic asks an organization's AI security server about a claude.ai upload under enforced Inference hooks file checks (Claude Enterprise beta). The file can continue normally, which follows an `allow`. The upload can be refused, unstored and not handed to Claude, which follows a `deny`. Or the server may not answer, which leaves the result to the **Failure handling** setting. The time that the server has for returning its verdict is the value the organization sets in **File verdict timeout (ms)**.